**What does auto-update do if my installed plugins end up wanting incompatible versions of the same dependency? And where would I even notice?**

When the version ranges that your installed Claude Code plugins set on a shared dependency have no overlap, such as `~2.1` in one plugin and `~3.0` in another, auto-update doesn't choose a side. It leaves the dependency at the version it currently has.

To see the problem, open `/plugin` in Claude Code and go to the **Errors** tab. It shows an entry that names the constraining plugin, which tells you whose range is involved in holding the dependency back.